**Q: Canopy sidebar: size, collapse behavior, contents?**

The Canopy build plan (`prompts/canopy/BUILD_PLAN.md` in Anthropic's archived `riv2025-long-horizon-coding-agent-demo` repository) makes the sidebar 240px wide, collapsible to a 60px view that shows icons only. Cmd+[ or the hamburger icon toggles it, with a 200ms collapse animation. Icons come from Lucide React at 20x20px.

For the current project, the sidebar groups links under four headers:

- Planning: Roadmap, Backlog, Active Sprints
- Board: Board (Kanban view)
- Reports: Burndown Chart, Velocity Chart, Sprint Report
- Project: Project Settings, Components, Labels

At the bottom are an All Projects link, a Create Project button and the collapse toggle.